**Some assistant turns in my eval report have a "> Render" control that I never configured. Where does it come from?**

The full viewer for `/claude-api hillclimb` reports adds it automatically. Whenever an assistant turn's `content` in a trace includes a fenced code block tagged `html`, `svg` or `json`, the viewer offers a "> Render" toggle for that block, and your runner writes nothing extra to get it. One condition applies: the turn must have no `attachments`. If it has them, the viewer suppresses the toggle for fenced blocks in that turn's text, which explains why certain turns with such blocks may lack it. The lite report has no such rendering and only links each trace file.